Today is the dividing line when Claude collects material for a weekly team report. Content from the past week, up to today, feeds both the Progress and the Problems sections, and content from today to the next week feeds the Plans section. These windows are set by `3p-updates.md`, the guide to 3P (Progress, Plans, Problems) updates in Anthropic's internal-comms skill in anthropics/skills.